Every night, a wholesale bakery's agent on the Claude API drafts delivery routes for the morning vans. Once a year, the same code recalculates ingredient quantities for the whole holiday catalog, where a wrong figure means wasted pallets of flour. The developer wants the nightly job to be economical and the yearly job to be careful, without maintaining two agents.

The effort parameter adjusts this tradeoff between thoroughness and token efficiency. It is set in the request under `output_config`. For the nightly routes, `medium` is often a favorable balance:

```
output_config: {effort: "medium"}
```

For the holiday recalculation, `max` is the value meant for work where correctness matters more than cost:

```
output_config: {effort: "max"}
```

The developer picks the value per job and checks that the chosen model supports the parameter.